Piano students talk to the same practice coach after every session, month after month. The solo developer wants the conversation to keep going without writing any code that trims or summarizes history.

Threshold compaction fits. This beta Messages API feature writes a summary of older context during an ordinary request once input tokens reach a chosen trigger. Every turn goes through the same Python call:

```python
response = client.beta.messages.create(
    betas=["compact-2026-01-12"],
    model="claude-opus-5-6",
    max_tokens=16000,
    messages=messages,
    context_management={
        "edits": [
            {
                "type": "compact_20260112",
                "trigger": {"type": "input_tokens", "value": 100000},
            }
        ]
    },
)
messages.append({"role": "assistant", "content": response.content})
```

The final line stores the whole `response.content`, so any `compaction` block holding the summary lands in the history automatically and the chat continues from it. The `max_tokens` value also caps the summary, so it needs room for a long one.